**`DELETE /domains/{domain_id}` in the Claude Tag API**

`DELETE /domains/{domain_id}` deletes one domain entry, an allow or block rule, from a Claude Tag Bundle. It is part of the Claude Tag API, a beta limited to Claude Enterprise organizations.

```
DELETE https://api.anthropic.com/v1/organizations/claude_tag/bundles/{bundle_id}/domains/{domain_id}
```

The response returns the deleted entry's ID in `bundle_domain_id`. The Java SDK names that field `bundleDomainId`, the PHP SDK names it `bundleDomainID`, and the C# and Go SDKs name it `BundleDomainID`.